**My Google Cloud login expired and Claude Code on Vertex AI just sat there retrying for ages. Also, messages from my other sessions show up as one collapsed line. Would upgrading help with either?**

Upgrading to Claude Code 2.1.228 helps with both. That release improved Vertex AI credential handling: expired or missing Google Cloud credentials now fail within seconds, where they used to be retried for minutes. It also changed how cross-session messages, meaning those that one Claude Code session sends to another, are displayed. The sender and the body now appear inline in place of the collapsed line.